**Saving files produced by Claude's code execution tool**

*Claude generates charts and spreadsheets in the code execution sandbox, and my server downloads them. It's a sandbox, so I figured I can just write each file under whatever name comes back. Any problem?*

Yes: the write happens on your disk, outside the sandbox. Always sanitize the filename first to prevent a path traversal attack, in which path segments inside a name steer the write to a location you didn't intend. Use `os.path.basename()` in Python or `path.basename()` in TypeScript, and write into a dedicated output directory.

In Python:

```python
import os

OUTPUT_DIR = "outputs"

def save_download(filename, data):
    os.makedirs(OUTPUT_DIR, exist_ok=True)
    safe_name = os.path.basename(filename)
    with open(os.path.join(OUTPUT_DIR, safe_name), "wb") as f:
        f.write(data)
```